Whether Claude Code pauses for an MCP server that hasn't finished connecting depends on what the hook's event allows. `Notification` and `SessionEnd` are examples of observational events, and on those an MCP tool hook gets no waiting period. `PreToolUse` and `Stop` are examples of events that let a hook block or change the result, so Claude Code holds the tool call for the server. Two limits bound that pause: the `timeout` of the `mcp_tool` hook and `MCP_TIMEOUT`.